**`latest_version_id` in `anthropic_skills` items**

`latest_version_id` is a read-only String on each entry of `items` in the `anthropic_skills` data source of the Anthropic Terraform provider (`anthropics/anthropic`, public beta). It holds the ID of the newest Skill Version, which is the version that `latest` references resolve to. The attribute is always set, for the reason that a Skill holds at least one version.

```hcl
data "anthropic_skills" "all" {}

output "newest_versions" {
  value = data.anthropic_skills.all.items[*].latest_version_id
}
```